**Impact list for turning off Anthropic's Compliance API**

*Need a list for a change ticket. What data is touched when the Compliance API goes off?*

Four kinds of data, and each behaves in its own way:

- **Activity Feed events:** new activity isn't recorded, and earlier events aren't deleted. Recording resumes when the API is back on.
- **Access Transparency events**, for enrolled organizations: still recorded but unreadable, then returned by the Activity Feed after re-enabling.
- **Local session transcripts**, for Claude Enterprise organizations: content isn't captured, and capture restarts from the point of re-enabling.
- **Plugins, connectors, and connector requests:** keys can't read them through the Admin API with `read:compliance_org_data` until the Compliance API is on again.

Flag in the ticket that uncaptured activity and transcripts can't be recovered.